**Q: Could someone show me concretely how the MCP tool call types are split up under SEP-1319? I learn better from code.**

Under SEP-1319, the Model Context Protocol (MCP) proposal created on 2025-08-08, the split takes two steps. The parameters of `tools/call` first become a top-level schema, shown here in TypeScript:

```ts
export interface CallToolRequestParams extends RequestParams {
  name: string;
  arguments?: { [key: string]: unknown };
}
```

The RPC method definition then only refers to that schema:

```ts
export interface CallToolRequest extends Request {
  method: "tools/call";
  params: CallToolRequestParams;
}
```

Note that the parameter schema extends `RequestParams`, while the method definition extends `Request`. This is the design as accepted; SEP-1319 is Final, and the current MCP specification is authoritative for any later changes.